On Friday afternoon, a developer at a customer-support chatbot company unlinks a client who wants to pay through another of their Claude organizations. The person who can approve is away until Monday, and all weekend the requests that bill this client are refused.

Linked billing, part of the Claude Platform OAuth beta, has a gap during this kind of move. It opens at the unlink and closes only when your back end exchanges the code from an approval for the other organization. Requests that bill the customer are refused for that whole stretch. The approval has to come from a person with the Admin or Billing role in the other organization, so begin the move only once that person is ready to approve. Then unlink, collect the approval, and exchange the code.